Lucía works on the front end of a monorepo and always launches Claude Code from `packages/frontend/`. Her team's shared procedures are stored at the repository root, so she has been copying them into her package, assuming that they'd otherwise be missed.

The copies are unnecessary. Those procedures are project skills, folders with a `SKILL.md` instruction file under `.claude/skills/`. Claude Code loads them from the directory where it starts and from every parent directory up to the repository root. Starting in `packages/frontend/` therefore picks up `packages/frontend/.claude/skills/`, `packages/.claude/skills/`, and the root's `.claude/skills/`.

When Lucía needs to switch to another package mid-session, she can move the session:

```text
/cd ../backend
```

On Claude Code v2.1.246 or later, `/cd` adds the new directory's project skills.